"It did something odd to my spreadsheet yesterday" is all that a budget analyst tells Tomás at the help desk. He has been asking people for screenshots to piece together what the Claude add-in did after each request, and the screenshots miss most of the steps.

A custom OpenTelemetry collector for Office agents gives him that sequence directly. Once one is configured, Office agents send trace data covering every user turn. Each turn arrives as a tree of spans, the individual records in a trace, and the tree captures the prompt, model calls, tool executions, file uploads, and context compaction events.

Tomás's company needs to be a Claude Enterprise organization or run a direct-provider deployment (Amazon Bedrock, Google Vertex AI, or a gateway). File upload spans appear only for users signed in with a Claude account, so direct-provider deployments don't receive them. Claude's response text isn't in the spans either.